Will a person at Anthropic look at what the misuse-detection systems flag in my workspace? If the workspace is on Enterprise Frontier Safeguards (EFS, in beta), the review feature that would allow this is always off. On Anthropic-managed storage the answer depends on whether the feature is on. When it is, a small and specialized group at Anthropic is able to review what automated safety monitoring has found. The feature is named Anthropic Human Review, often shortened to Human Review.